"Pull the part number from the box, then get the price element and send both to the path above." That sentence comes from the instructions for a vintage motorcycle parts catalogue, where Claude copies supplier listings into a database. Its author avoided repeating words, as he was taught in school.

An Agent Skill, the instruction set that Claude reads from `SKILL.md` when a task needs it, calls for the opposite habit. The author picks one term per concept and uses it throughout, because consistency helps Claude parse and follow instructions. Three mixes to avoid are "API endpoint", "URL", "API route" and "path"; "field", "box", "element" and "control"; and "extract", "pull", "get" and "retrieve". The consistent choices are always "API endpoint", always "field" and always "extract":

```markdown
1. Extract the part number field.
2. Extract the price field.
3. Send both fields to the API endpoint.
```